**Which tags can members apply to chats and sessions?**

Members can put a tag on a chat or session when that tag is marked as allowed there. This matters to anyone building `claude_apps` reports in Claude Platform's beta Usage and Cost Analytics API (`analytics-usage-cost-2026-08-24`). To find out, use an Enterprise Admin API key with the `read:project_tags` scope, call List Project Tag Keys, and look for `true` in `allow_on_chats_and_sessions`. The Java and PHP SDKs name it `allowOnChatsAndSessions`, and C# and Go use `AllowOnChatsAndSessions`.